A construction coordinator named Aisha needs a long status report assembled, but she has to leave her desk for a site visit in ten minutes. In the past she has postponed such jobs until she could sit and watch a chat window from start to finish.

With Claude Tag, which adds Claude to a channel in a team workspace like Slack on Team and Enterprise accounts, she can hand over the task and go. She tags Claude in the channel with the request, and it can keep working while she moves on to other priorities. Claude lets her know when it is done, or when a decision needs her input. At the site, Aisha can check in and follow up from any device her workspace is connected to, so a question from Claude need not wait until she is back.